A customer emails a job shop a dimensioned print as a PDF and nothing else. The estimator wants to know how the quoting workflow classifies a package like this and where the 3D shape comes from.

The claude-for-manufacturing plugin's geometry estimate contract calls this geometry path `C2`. It applies when the package holds a drawing, which may be a PDF, an image or a text extract. The model is generated from the drawing's dimensions, tolerances and notes.

The estimate's `origin` field then takes one of two values: `built_from_drawing` for a generated model, or `hand_entered` when an estimator typed the feature list from the drawing. Other lines also end up on C2: a 3D file that arrives with a drawing, a new revision of the same part, and a path B line whose prior model is unavailable.